**Need roughly 200K tokens back in a single response from Claude Sonnet 5. Doable?**

Only through batches, and only as a beta. On the synchronous Messages API, Claude Sonnet 5 tops out at 128K output tokens, which is short of your target. The Message Batches API lifts the limit to 300K output tokens for this model, provided you send the beta header:

```
output-300k-2026-03-24
```

Both conditions matter: the higher limit belongs to the Message Batches API, and it depends on that header. A 200K-token response fits within the 300K batch limit. The Batch API also discounts Claude Sonnet 5 input and output by 50%.